Midway through scripting the cloud setup for a board-game rules bot, an engineer gets stuck. The bot calls Claude at `claude.googleapis.com`, and he has been guessing at which access to grant and which kinds of activity logs exist.

That host identifies Claude Models on Google Cloud (Anthropic managed), where Anthropic operates the Claude API and you use it through your Google Cloud project. This offering has IAM permissions, IAM roles and audit log types. All three are covered in the reference "IAM permissions for Claude Models on Google Cloud (Anthropic managed)":

https://platform.claude.com/docs/en/api/claude-models-on-google-cloud-anthropic-managed-iam-permissions

The roles that grant access are `roles/claude.admin`, `roles/claude.user` and `roles/claude.viewer`, so his script can name one of those after he looks up the permissions.

Access is granted to each Google Cloud offering separately. Agent Platform IAM roles are the ones for Claude Models on Google Cloud (Google managed), the offering that Google operates.